Heating and cooling technicians consult a phone app on the job, typing questions about compressors and ductwork and reading Claude's replies word for word. Because the app covers one trade, its developer figures it counts as narrowly limited.

Subject scope isn't what decides the matter on Claude Platform. An assistant that covers only one field, such as legal research, is still promptable if end customers (your own customers) can ask in their own words and get Claude's answers as written. Both conditions hold for the technicians' app. To be non-promptable, an offering has to reliably limit the instructions, the output, or both, through guardrails the product enforces. If the developer offers Enterprise Frontier Safeguards (EFS) or, on certain models, zero data retention (ZDR), each end customer has to be eligible when first served with it.